A travel-planning agent already marks four pieces of its prompt for reuse by putting `cache_control` on four content blocks. To cover the growing chat as well, the developer added `cache_control` at the top level of the Messages API request, and the call started failing with a 400 error.

The two styles of prompt caching are compatible, but they share a limit. A request has 4 breakpoint slots, where a breakpoint marks the end of a cached prefix. Explicit breakpoints on blocks each take a slot, and the breakpoint placed by automatic caching (the top-level field) takes one too. With 4 explicit block-level breakpoints present, nothing is left for the automatic one, and the Claude API returns the 400.

The fix is to remove one explicit marker, leaving at most 3 next to the top-level field, or to drop the top-level field and keep all 4.